**The `worktree-<name>` branch after `git worktree remove`**

The `worktree-<name>` branch is the one Claude Code creates when you pass a name to `--worktree`, which sets up a git worktree: a separate working directory on its own branch. If you delete that worktree with `git worktree remove` and later pass the same name to `--worktree` again, Claude Code overwrites the branch and does not check it for unmerged commits. Push or merge the commits before you reuse the name. When commits have already been lost this way, ask Claude to search for them with this command:

```bash
git fsck --no-reflogs
```